**Questions Teams Ask Before Touching Their Preserved-Thinking Harness**

On Claude API models with preserved thinking (Claude Fable 5.2, Claude Mythos 5.2, Claude Fable 5.1, Claude Mythos 5.1, Opus 5.5+, Sonnet 5.5+ and Claude Haiku 5.5), the `signature` of each `thinking` block records the `system` prompt, the tool set and the messages that came before it. The API requires that prefix to match when the block is replayed.

*Does moving a `cache_control` marker break the match?*
No. Cache markers belong to Tier 0, the changes that leave the compared prefix alone. Reordering the `tools` array is also Tier 0, as are server-side threshold compaction and context editing.

*Our users can regenerate, rewind, restore a checkpoint or branch. Is that a problem?*
None of these is an edit. A retry is equally safe, and so is editing the latest turn and resubmitting it.

*What about switching models?*
A switch is not a prefix edit. A separate model check decides whether the current model can read the block at all.

*How are the real causes ranked?*
Severity runs from Tier 0 to Tier 4. Whatever falls in Tiers 0-2 is settled once, and the harness then stops breaking. Tiers 3 and 4 cost something in every conversation that reaches them, so measure those before deciding.

*Can we prune old tool results to save tokens?*
That is Tier 4, and it has no workaround. The tier also covers snipping, removing content after a cache breakpoint, a missing predecessor, and a strip-and-retry that goes unrecorded. Stop doing these. The exception is a secret, personal data or injected text, which should still be removed.